**Get file metadata** is an endpoint of Anthropic's Compliance API for files referenced in chat messages. It retrieves a file's metadata without downloading the file content. The file is identified by `claude_file_id` in the path:

```http
GET /v1/compliance/apps/chats/files/{claude_file_id}
```

A caller who wants the bytes themselves uses the sibling `/content` endpoint, which adds that segment to the same path.